**OpenAlex connector: tool list**

The OpenAlex connector, which gives Claude access to the OpenAlex index of scholarly research, lists 14 tools on the Claude marketplace. In alphabetical order they are:

- `analyze_works`
- `claim_author_profile`
- `find_candidate_works`
- `get_entity`
- `get_my_account`
- `get_work`
- `group_works`
- `list_citations`
- `list_my_curations`
- `read_docs`
- `resolve_references`
- `search_entities`
- `search_works`
- `submit_curations`